**Replay is safe after a rejected retry**

Replay, in the Claude API's message threads beta, means sending your full copy of the conversation in a new create request. It is the safe answer when the API rejects a continue request that you retried after a dropped stream. The rejection has an ordinary explanation: the connection might have failed while the server was still generating the response, or after the server had already saved it. Send your exact copy with `"thread": {"type": "create"}` and carry on from the new response `id`.